**We're building a facilities dashboard. Can Zoom's API tell me what devices a Zoom Room has and what its sensors report? We also move rooms between locations now and then.**

It can do each of those. The Zoom Rooms endpoint inventory in the Zoom plugin for Claude includes four per-room operations that fit:

```
GET /rooms/{roomId}/devices              # listZRDevices
GET /rooms/{roomId}/sensor_data          # getZRSensorData
PUT /rooms/{roomId}/location             # changeZRLocation
GET /rooms/{roomId}/virtual_controller   # getWebzrcUrl
```

`listZRDevices` lists the room's devices, and `getZRSensorData` gets its sensor data. Changing a room's location is a `PUT` request, `changeZRLocation`. The fourth operation, `getWebzrcUrl`, gets the Zoom Rooms virtual controller URL. Every path follows the base URL `https://api.zoom.us/v2`, and the names after each path are Zoom's operation IDs.